**Q: Why is Claude Managed Agents marked as not eligible for ZDR, and are there any exceptions at all?**

The reason is state. ZDR stands for Zero Data Retention, and sessions in Claude Managed Agents (beta, header `managed-agents-2026-04-01`) are stateful resources: their transcripts persist until you delete them. For that reason the feature is not eligible for ZDR. There is one exception, which is self-hosted Managed Agents under Legacy ZDR. Both parts of that exception matter, since it covers the self-hosted form and the Legacy ZDR arrangement together. Outside that case, treat a session's transcript as stored until you delete it yourself.